`inference_hooks_not_checked_reason`, an optional field on the Claude Compliance API's `claude_file_uploaded` activity, explains why a file was stored with no verdict from the Inference hooks endpoint. Its values are `"circuit_breaker_tripped"`, `"failed_open"` and `"unspecified"`. The field is absent when the file was checked, yet absence does not prove that a check ran. It is also absent in shadow mode, when the Inference hooks rollout percentage left the file out, where no check applies to the upload, and on records from before the field existed.